**MacOS-MCP tool list**

MacOS-MCP, the lightweight MCP server that bridges AI agents with the macOS operating system, exposes eleven tools. In the order its Claude marketplace listing shows them, they are App, Shell, Snapshot, Click, Type, Scroll, Move, Shortcut, Wait, Scrape and Notification. An agent connected to the server uses these tools for desktop interaction on a Mac.